**A coding helper that runs commands and edits files**

A developer making a terminal coding helper wants Claude to run shell commands and change source files. She starts drafting her own parameter layouts for both jobs and wonders whether Anthropic already supplies them.

It does. The Claude API offers the bash tool and the text editor tool, which are Anthropic-schema client tools: tools whose schema comes from Anthropic. Like other client tools, they belong in the top-level `tools` parameter of the request. The declaration differs from that of a user-defined tool, which is described with `name`, `description` and `input_schema`. An Anthropic-schema tool is declared by a `type` value that is versioned by date.

Accepted fields are specific to each tool. She should check the fields for bash and for the text editor separately and not assume that one entry can be copied for the other.